Adding `web_fetch` to a Claude API request makes fetching possible without scheduling it. Claude determines when to fetch from the prompt and the URLs that are available, the API retrieves the content, and Claude analyzes it and responds with optional citations. In this Python SDK call, `claude-opus-5-6` decides whether to retrieve the link:

```python
client = anthropic.Anthropic()

response = client.messages.create(
    model="claude-opus-5-6",
    max_tokens=4096,
    messages=[
        {
            "role": "user",
            "content": "Summarize this article: https://example.com/article",
        }
    ],
    tools=[{"type": "web_fetch_20260318", "name": "web_fetch"}],
)
print(response)
```